The director of a civil rights clinic is thinking about how closely student work should be watched once AI-assisted drafts enter the picture. She wants to know where she gets to decide that. In the legal-clinic plugin of Anthropic's claude-for-legal repository, she decides it during the cold-start interview, the supervising professor's one-time setup run with `/legal-clinic:cold-start-interview`. The skill calls supervision style the key decision and offers three options:

- a formal review queue;
- configurable flags;
- lighter-touch supervision.

The choice matters because, as the plugin's README puts it, "Nothing leaves the clinic without going through the supervision model the professor set at setup." When the clinic's CLAUDE.md context file is written, the skill tells Claude to show her the supervision choice for confirmation.